Which channels MCP contributors officially use, how they should use them, and how project decisions get written down are questions that one Model Context Protocol (MCP) document answers. That document came from @localden on 2025-07-17 through PR #1002, and its sponsor field reads None. Its type is Process. Its number is 994 and its title is "Shared Communication Practices/Guidelines," so it is cited as SEP-994.